`config/mcp-gateway.yaml` configures the MCP Gateway, the Anthropic-provided component that routes requests to internal MCP servers in a Docker Compose deployment of MCP Tunnels (private beta). When `tunnel_domain` is set, the keys under `routes` are subdomain prefixes. The domain and routes below are examples to replace with real ones.

```yaml
listen_addr: ":8080"
log_level: info
shutdown_timeout: 30s
tunnel_domain: abcd1234.tunnel.anthropic.com
tls:
  cert_file: /data/tls.crt
  key_file: /data/tls.key
routes:
  docs: http://docs-mcp.internal:8080
  search: http://search-mcp.internal:8080
upstream:
  allowed_ips:
    - 10.0.0.0/8
```

A companion file, `config/cloudflared-config.yaml`, needs an `ingress` entry of `service: http://mcp-gateway:8080` so that cloudflared, Cloudflare's tunnel agent, points at the gateway.